**The `multiagent` argument in the Python SDK**

`multiagent` is the argument of `client.beta.agents.create(...)` through which a Claude Managed Agents (beta) lead agent lists its subagents. Here `reviewer_agent` and `test_writer_agent` are previously created agents:

```python
multiagent={
    "type": "multiagent_20261001",
    "subagents": {
        "type": "enabled",
        "predefined_agents": [
            {"type": "agent", "id": reviewer_agent.id},
            {"type": "agent", "id": test_writer_agent.id},
        ],
    },
},
```

This type, unavailable on Amazon Bedrock, also enables dynamic workflows by default. Unless you turn them off, the agent can plan large work that runs many agents in the background.